Hannah, a graduate student cleaning up simulation output, wrote a check that refuses `rm -rf` in Claude Code. She expected anything her check let pass to count as approved, so she was puzzled that `rm file.txt` still went through the usual permission handling.

That is how Claude Code `PreToolUse` hooks work. Such a hook runs before a tool call, and her script ends harmless cases like this:

```bash
exit 0  # no decision; normal permission flow applies
```

Exit code 0 with nothing printed tells Claude Code only that the hook has no decision to report. The tool call then carries on through the normal permission flow. Her hook is able to deny a call by printing a `permissionDecision` of `"deny"`, but keeping quiet is not an approval.